"Which earlier reasoning got thrown away?" A developer of a home-renovation planner on `claude-sonnet-5-5` hoped to answer that cheaply, by reading the result of a size check instead of running a full request.

Token counting on the Claude API can't answer it. Its result has no `input_transformations` array, so nothing names the thinking blocks that were dropped or gives a reason. That array comes with a Messages response when the request carries the beta header `anthropic-beta: thinking-binding-controls-2026-08-01`. It sits beside `usage`, and each entry looks like this:

```json
{
  "type": "thinking_dropped",
  "path": "messages.1.content.0",
  "reason": "prefix_binding_mismatch"
}
```

To see the list, the planner should send the conversation through the beta Messages method with `thinking.block_binding.prefix_mismatch_behavior` set to `"drop_block"`. A `prefix_binding_mismatch` entry means content before that block changed, which the planner's code has to fix.